To allowlist a contact in the Claude Code iMessage plugin, start from what appears at the top of the conversation in Messages.app. A contact shown as an email is entered as that Apple ID email. A contact shown as a phone number is entered in `+country` format, keeping the `+` and leaving out spaces and dashes. In case of doubt, check the output of the `chat_messages` tool, or the pending entry in `access.json` if the `pairing` policy is active. The identifier found this way is called the handle address.

```
/imessage:access allow +15551234567
```